**CourtListener in the Claude Marketplace**

CourtListener is a legal research platform run by Free Law Project, and a plugin of the same name in the Claude marketplace connects Claude to it. The plugin's listing states its purpose in one line: "Legal research across millions of court records."

Free Law Project is responsible for both the platform and the plugin, which it builds and operates. The organization is a 501(c)(3) nonprofit, described in the listing as dedicated to making the law broadly accessible.

According to the listing, the connection gives Claude access to five kinds of material:

- millions of U.S. court opinions
- PACER dockets, a docket being the record of proceedings in a case
- judge profiles
- oral arguments
- citation data

The listing also says whom the plugin is meant for. It calls CourtListener suited for attorneys, legal researchers, journalists, academics and pro se litigants, the last term meaning people who represent themselves in court. What these five groups share, in the listing's words, is a need for "fast, reliable access to primary legal sources." The audience therefore reaches beyond practicing lawyers to reporters, scholars and individuals handling their own cases, all of whom reach the same body of U.S. court records through the plugin.